**Could agent code impersonate my whole app?**

*The sandbox holds just one customer's Linked billing access token. Is there any path from there to something more powerful?*

There is one, if the sandbox can obtain a JWT. Your app proves its identity with client authentication, a JWT from your identity provider. A JWT that matches that setup, or that matches one of your federation rules, would let code in the sandbox authenticate as your app or as one of your service accounts.

Close both routes to such a token:

* Mount no identity token in the sandbox.
* Give the sandbox no access to a cloud metadata server.

These rules cover agents that work for one customer under Linked billing, part of the Claude Platform OAuth beta.